A data science student named Tomás has a blank Jupyter notebook open and an assignment: have a language model write database queries from everyday questions. He isn't sure what to install or import before writing any logic.

The Claude Cookbook notebook "How to make SQL queries with Claude" starts with a short Python setup that he can copy. One cell installs the Anthropic Python SDK:

```python
%pip install anthropic
```

The next cell imports `sqlite3` for the test database and the `Anthropic` client class, creates the client for the Claude API, and stores the model name in a constant:

```python
import sqlite3
from anthropic import Anthropic

client = Anthropic()
MODEL_NAME = "claude-opus-5-5"
```

Tomás then uses `client` to send requests to Claude and passes `MODEL_NAME` as the `model` argument of `client.messages.create`. The `sqlite3` import lets him build the database that the generated queries run against.